Kwame's saved script audits each file in his e-commerce repository. He stopped one slow worker partway through, and the results came back with an empty hole that his later code tripped over.

This is expected in a Claude Code dynamic workflow, the JavaScript script that orchestrates subagents. A call to `agent()`, which spawns one subagent, resolves to `null` in two cases: someone stops it mid-run, or it meets an API error it cannot recover from. `pipeline()`, which runs one subagent per list item, does not remove those values. Each `null` stays in the results array, and so does the slot of an agent that stalled on every attempt.

Filtering the array clears them:

```javascript
const audits = await pipeline(found.files, file =>
  agent(`Audit ${file} for missing authentication checks.`, { label: file }),
)

return audits.filter(Boolean)
```

Here `found.files` is the file list from an earlier step, and `.filter(Boolean)` discards the `null` entries.